"Powered by Claude" is a page on Anthropic's claude.com site that presents a curated list of businesses that use Claude to build better, faster, and safer. Each entry carries a short description of the company's product and one or more category labels, such as Cybersecurity or Coding tools. Trail of Bits, Triple Whale, Uptycs and Vanta are among the companies listed.